Full-text search with Atlas Search, semantic search with Vector Search, and Hybrid Search all fall under one skill in the MongoDB Atlas (Managed MCP) plugin from the Claude marketplace. Its description gives it a broad trigger, saying to use it for "ANY question about MongoDB search." The skill with this scope is `mongodb-search-and-ai`.